Issue references such as `ABC-123` suggest a team keeps its work in a Linear workspace, according to the claude-automation-recommender skill from the Claude Code Setup plugin in anthropics/claude-plugins-official. Such a team may want help with sprint planning and backlog management, or may want TODOs in the code turned into issues automatically. For these uses the skill recommends an MCP (Model Context Protocol) server called Linear MCP.